**Getting out of a working copy that won't be removed**

Daniel has been trying an experimental parser in a worktree, a separate working copy that his Claude Code session works in. He wants to leave it and move on, but Claude Code reports that the worktree stays. The notice takes one of three forms:

```
Worktree kept: a <kind> is still running
Worktree kept: teammates that started there
Worktree kept: this session doesn't own it
```

Each form names a reason for keeping the worktree: something is still running, teammates started there, or the current session isn't its owner. None of them forces Daniel to wait. To leave right away, he asks Claude to exit the worktree without removing it, for example: "Exit this worktree, but don't remove it." The session leaves, and the worktree remains in place.